**Instructions and definitions that most requests never use**

Every uncached token in a Claude API request delays the first token of the reply, including instructions for rare cases and definitions of seldom-used tools. Such content can wait outside the context until the model loads it. For instructions, the mechanism is skills; for tool definitions, it is tool search. Loading later may mean an additional call or turns spent retrieving what was formerly in the prompt, so compare timing and results on an eval before adopting either.